A market-intelligence product profiles a dozen competitors one after another, and the reports take too long. The profiles do not depend on each other, so the developer wants them researched side by side.

Parallel subagents fit this job. A subagent is a helper agent to which the main agent hands a subtask. Claude Fable 5 dispatches parallel subagents more readily than prior models, and the recommended approach is to use them frequently while giving explicit guidance about when delegation is appropriate. A short prompt sets that rule:

```text
Delegate independent subtasks to subagents and keep working while they run. Intervene if a subagent goes off track or is missing relevant context.
```

Each competitor profile counts as an independent subtask. The prompt tells Claude Fable 5 to continue its own work in the meantime and to step in when a helper drifts or lacks needed information.